Hannah teaches a weekend coding workshop and wants a tiny, packaged command that makes Claude Code greet her students. Her plugin directory, `my-first-plugin`, already has its manifest, but nothing to run yet.

She needs a skill. In a Claude Code plugin, each skill is a directory under `skills/` containing a `SKILL.md` file. Hannah creates `my-first-plugin/skills/hello/SKILL.md` with frontmatter between the `---` lines and the instructions below it:

```markdown
---
name: hello
description: Greet the user with a friendly message
disable-model-invocation: true
---

Greet the user warmly and ask how you can help them today.
```

The line `disable-model-invocation: true` stops Claude from running the skill on its own. Its command joins the plugin name and the skill name, so in a session with the plugin loaded she types `/my-first-plugin:hello` and Claude replies with a greeting.